**Requests in flight and new requests end differently**

Picture a long response still being generated when a customer's connection ends. That request completes, and its cost goes to the customer. Fresh requests that bill the customer are handled differently: they typically stop within about 10 seconds, so the cutoff is quick but not instant. The timing does not depend on which side ended the connection. This is how unlinking behaves in Linked billing, a feature of Claude Platform OAuth, which is in beta.